**"Autonomously runs" makes me nervous. If Adspirer Search Ads builds a campaign, does it start spending the moment it's created?**

No. New campaigns created by Adspirer Search Ads start paused. The plugin's listing on the Claude marketplace gives this as the reason that "nothing goes live without you." The listing divides the roles this way: you set the strategy and you approve the moves, while Adspirer plans, launches and runs search campaigns on Google Ads and Microsoft Advertising (Bing Ads). The word "autonomously" does appear in the product's description, but it sits alongside this approval step and the paused starting state for new campaigns.